**Six of my EFS trust policies mention `anthropic-storage-broker-`, and one says `anthropic-review-broker-`. Typo in the template?**

That difference is intended. In Enterprise Frontier Safeguards (EFS, in beta) customer-owned storage on Amazon S3, the `review` role trusts Anthropic roles whose names start with `anthropic-review-broker-`. The other six trust names that start with `anthropic-storage-broker-`.

The name prefix is only one condition. For all seven IAM roles, the calling role has to be in Anthropic's AWS account, `804820989669`, and the caller must be in Anthropic's AWS organization. Every role also requires your external ID and a source identity from that role's permitted set. Your setup file from the Claude Console has each role's full policy.